**Some thinking blocks come back with `"thinking": ""`. I've been filtering those out as junk. Is that fine?**

Those blocks aren't junk, so remove the filter. On Claude models with preserved thinking, such as Claude Sonnet 5.6, a block with empty text is complete: the reasoning is stored, encrypted, in its `signature`.

```json
{ "type": "thinking", "thinking": "", "signature": "..." }
```

The filter hurts whichever way it plays out. When it catches all the blocks, Claude no longer has that reasoning. When it catches only some, the history has a gap, and the thinking after the gap becomes invalid, so the Claude API request fails the prefix check and can return a 400 error.